**Fixing `Google Cloud authentication failed`**

Claude Code's `Google Cloud authentication failed` error, raised on a 403 from Google Cloud's Agent Platform, calls for two checks. First, confirm that the IAM roles Claude Code needs are granted to the identity you authenticate with. Second, confirm that the model is enabled for your Google Cloud project. There are two exceptions. If you set `CLAUDE_CODE_USE_ANTHROPIC_GOOGLE_CLOUD`, follow the steps for Claude Models on Google Cloud (Anthropic managed) instead. If the hint says credentials are managed by this environment, retry or contact your administrator.